**`message.OfUser != nil` as a role check in the Claude API Go SDK v2**

`message.OfUser != nil` is true when a `MessageParam` is a user message. It replaces `message.Role == anthropic.MessageParamRoleUser`, since v2 removed `MessageParamRole`, `BetaMessageParamRole`, and their constants. The union has one pointer field per role:

| Field | Type |
| --- | --- |
| `OfUser` | `*UserMessageParam` |
| `OfAssistant` | `*AssistantMessageParam` |
| `OfSystem` | `*SystemMessageParam` |

For the role as text, `message.GetRole()` returns a pointer to a `string`. That pointer is `nil` when no field is set.